**`sources.enabled.slack_channel` in `anthropic_beta_claude_tag_slack_workspaces`: what's inside?**

One read-only field, `slack_channel_id`. It is a String holding the channel's identifier, and it starts with `slch_`. In this data source of the Anthropic Terraform provider, `sources` names the settings level that each Claude Tag setting comes from, and `slack_channel` is one of those levels. The shape is identical under `items.sources.enabled` and `items.sources.environment_id`, so both `items.sources.enabled.slack_channel.slack_channel_id` and `items.sources.environment_id.slack_channel.slack_channel_id` carry a `slch_` identifier. That format differs from Slack's own channel identifiers, which start with `C` or `G`, such as `C0456EFGH`.